**`CLAUDE_CODE_DISABLE_EXPERIMENTAL_BETAS` and tool search**

Setting `CLAUDE_CODE_DISABLE_EXPERIMENTAL_BETAS` keeps tool search off in the Claude Agent SDK. Tool search is the on-demand loading of tool definitions, normally controlled by the `ENABLE_TOOL_SEARCH` environment variable, but setting that variable yourself can't override this one. There is an organization-level exception: on Claude Code v2.1.227 or later, your organization can keep tool search on under this variable through managed settings, depending on how you sign in and connect.